**Q: Our team bundle plugin, `backend-standard`, just gained a new dependency. I remember updates not bringing in new dependencies. Does `claude plugin update` handle that now?**

On Claude Code v2.1.319 or later it does. Updating the dependent plugin also installs any declared dependency that's missing, whether you update from the shell or choose **Update now** in `/plugin`:

```bash
claude plugin update backend-standard
```

Two exceptions apply. The update doesn't install the missing dependency when non-essential traffic is turned off. It also never installs a dependency with a `command` source and never runs a dependency's `headersHelper`, so users install those dependencies themselves. `/reload-plugins` is another operation that installs missing declared dependencies, under the same `command` and `headersHelper` limits.